CREparser Lease Abstraction, a connector in the Claude marketplace, checks a letter of intent (LOI) or term sheet against the signed lease. Its listing names two kinds of finding. The connector flags every term that deviates, and it also flags every right or obligation that the lease adds and that the LOI never mentioned. This comparison is offered alongside its lease abstracts.